Jonas keeps his configuration in a dotfiles repository and edits his code-style instructions there. After each edit he copies the folder into `~/.claude/skills/` by hand, and sometimes he forgets.

Claude Code accepts a symlink instead. A skill is a folder with a `SKILL.md` instruction file, and in the enterprise, personal, or project location the `<skill-name>` entry can be a symlink to a directory elsewhere on disk:

```bash
ln -s ~/dotfiles/skills/code-style ~/.claude/skills/code-style
```

Claude Code follows the link and reads `SKILL.md` from the target directory. If Jonas also links the same target from a project's `.claude/skills/`, he doesn't get a duplicate, because the skill loads once even when several locations point at it. These rules cover only those three locations; skills shipped inside a plugin handle symlinks differently.